**Windows-MCP: model requirements**

Windows-MCP, the Claude marketplace plugin that bridges large language models (LLMs) and the Windows OS, lists a feature titled "Use Any LLM (Vision Optional)". Its listing says that the project does not rely on traditional computer vision techniques or on fine-tuned models and that it works with any LLM. The listing credits this approach with reducing complexity and setup time.